To expose metrics from a self-hosted Claude Managed Agents server to the local machine only, give `OTEL_METRICS_EXPORTER` the value `prometheus` and leave the address unset. The server then opens its Prometheus metrics endpoint at the default `localhost:9464`. Until you enable it, that listener does not run. Because the endpoint checks no credential, network reachability of its listening address is what controls access to the metrics.